**What does AirOps actually do, and where does Claude come in?**

AirOps is a software startup based in North America. It helps marketing teams understand how their brand shows up in AI search and create content that wins more visibility there. Its customers include Ramp, Kayak, Chime, Carta and Rippling, and it works with them to measure AI visibility, find high-impact content opportunities and produce outputs at scale. According to Anthropic's AirOps case study, Claude powers both sides of the platform: it generates long-form content that has to meet a rigorous quality bar, and it evaluates that content before it ships.